**Can I put our shared API key in the `env` block of the MCP file we push to every machine?**

*I'm rolling out `managed-mcp.json` for Claude Code, and one internal server needs a key. Pasting it into `env` seems simplest.*

Don't do that. `managed-mcp.json`, the administrator-deployed file that gives Claude Code a fixed set of MCP servers, is readable by any user on the machine, so API keys and other credentials don't belong in its `env` blocks.

Supply credentials per user through one of three mechanisms:

- **`${VAR}` expansion** pulls the secret out of each user's own environment.
- **OAuth or per-user headers** have every person authenticate under their own identity.
- **`headersHelper`** produces the credentials at the moment the connection is made.